A sales coordinator checks on a customer's quote and finds no quote, only a set of drafted questions. He wants to know where things stand and why. In the Claude for Manufacturing plugin, a chain is a numbered sequence of steps, and `approval-gates.md` says it stops at each approval gate and names the gate and step in the chain's own numbering. The file's example reads: "Paused at Gate 1, step 4. The questions are drafted for you to send. Nothing downstream runs until the customer answers." If he asks where sign-off is needed, the skill lists every gate with its step, never a bare count. Work that depends on the far side of a gate is not drafted ahead of it: no customer quote is written while its questions are open, and no hour is derived from a model before the estimator has confirmed it.